Neither Bedrock list of models for classifier refusals contains the other, so checking one says nothing certain about the second. A classifier refusal is a Messages API response in which a safety classifier declined the request. Someone looking up Claude Mythos 5 finds it under Amazon Bedrock and not under the other Bedrock platform. A lookup for Claude Sonnet 5.6, Claude Opus 5.6, Claude Mythos 5.2 or Claude Fable 5.2 gives the reverse result: between the two, those four models are listed only under Amazon Bedrock (bedrock-runtime).